A Claude data export gives a user a downloadable copy of their data, but it can't serve as a transfer tool between personal accounts. Exported data can't be imported into another personal Claude account. Anthropic also doesn't support migrating data from one personal account to another, so chats exported from one can't be loaded into a second.